When a research project stalls, the researcher returns to the parameter strategy; when a crisis hits, the adversity playbook is the document to consult. The risk assessment comes up for review every quarter, and the decision tree gets regular updates. Skill 8, Integration and Synthesis, of the scientific-problem-selection skill in the Bio-Research plugin groups these four under the name Living Documents.